**Does a Claude plugin marketplace have to be on GitHub?**

*We've got repos scattered across GitLab, Bitbucket and GitHub Enterprise, and I'd like to know which ones I can point Add marketplace at.*

GitHub isn't the only option. A plugin marketplace is a Git repository containing plugins. For one that you add yourself through **Add > Add marketplace** on Claude's plugins page, these work:

- GitHub repositories
- GitHub Enterprise repositories
- Public GitLab repositories
- Public Bitbucket repositories

Note the word "public" on the last two. Also, if the goal is for your organization to distribute plugins from its own repositories, those plugins come through organization settings instead of this dialog. Directory checks by Anthropic don't cover marketplaces you add, so use trusted ones.